Noise is the score in Claude Code's `/eval-builder` (public beta) that gives the average number of comments `/code-review` makes when it reviews a healthy pull request, one with no known bug. The count includes nits and pre-existing bugs that a review can hide. Comments that you label as real bugs are left out of it. An example result:

```text
Noise       4.1 comments per review of a healthy PR, 0.3 of them important
```